A platform lead named Tunde oversees a team with mixed habits. Some engineers work with GitHub Copilot, while others use different AI agents. He wants all of them to draw their answers about Microsoft products from the vendor's own current material, and he asks whether one connection can serve more than one assistant.

The Microsoft Learn MCP Server addresses that question. An MCP server is a service that AI clients connect to in order to use its tools. According to its Claude marketplace listing, this server "enables clients like GitHub Copilot and other AI agents to bring trusted and up-to-date information directly from Microsoft's official documentation." GitHub Copilot is named there as one example of a client, so other AI agents are covered too. Tunde's engineers who use Claude can choose "Add to Claude" at claude.com/marketplace/plugins/microsoft-learn.